The foundation phase of Anthropic's legal adoption roadmap, which precedes a Claude pilot, is when enterprise controls need to be configured. The roadmap names four: SSO (single sign-on), SCIM (a standard for provisioning user accounts), audit logs and custom data retention. It also tells teams to scope governance in parallel, so that legal hold, privilege protection and data-privacy review run alongside access setup.